**Routing MCP traffic without inspecting the payload**

Load balancers, proxies and observability tools spend less time and computation when they can handle a request from its headers alone. For Model Context Protocol (MCP) traffic on the Streamable HTTP transport, the approach is to mirror important JSON-RPC payload fields into ordinary HTTP headers, which removes the need for deep packet inspection. This design comes from SEP-2243, "HTTP Header Standardization for Streamable HTTP Transport", created on 2026-02-04 and kept as a historical record of what was accepted.